**Q: I keep hearing that the newer Opus models sometimes hand a conversation over to a weaker model. Is that going to happen to me constantly?**

Probably not. Most requests sent to Claude Opus 5.6, Opus 5.5 or Opus 5 never encounter a fallback safety intervention. Only a narrow set of higher-risk requests is affected, and those are handled in one of two ways: the request falls back, meaning it is re-run on a less capable model, or it is blocked directly. Anthropic designed the safeguards this way so that it can keep supporting everyday work on these three models while limiting the risk of misuse.